**Q: Whenever I ask Claude Code who calls a function in our huge repo, it goes through file after file. Can it look symbols up more like an IDE does?**

Yes, with a code intelligence plugin. It lets Claude find a symbol's definition or its callers through the language server instead of scanning files.

This matters most in a monorepo or a very large single repository, where file reads unrelated to the task can fill the context window, cost tokens and degrade Claude's performance. A code intelligence plugin is independent of Claude Code's other large-codebase settings, so you can add it alongside per-directory CLAUDE.md files, `Read` deny rules or `worktree.sparsePaths` without giving any of them up.